Midway through linking her nonprofit's donor tool to Claude, Adaeze reaches a screen about how to log in. The preselected option doesn't match the vendor's instructions.

She is adding a custom connector, a link to a remote MCP (Model Context Protocol) server. Under Sign-in method, Claude detects an option, and she can change it if the server needs something different. The choices are "OAuth," "API key," and "No sign-in."

Picking "OAuth" brings a second choice, which is how Claude identifies itself to the server: "Claude's OAuth client (CIMD)," "Automatic registration (DCR)," or "Your own OAuth client." That last option is only for servers whose documentation requires a client you register yourself. On Team and Enterprise plans, an API key is a shared credential that gives every user the key's access.